Proof that a self-hosted Claude Managed Agents server has dynamic workflows (beta) switched off comes from asking it for an agent that uses them. Attempt to create one whose multiagent configuration enables workflows:

```json
{ "type": "multiagent_20261001", "workflows": { "type": "enabled" } }
```

A server with the feature off rejects the request with status `400`, and the error includes the text `this server runs no workflows`.